The time sentence in Anthropic's elapsed-time technique for Claude API agents reads: "Time matters here: do not spend time that can be avoided, and the earlier a correct result is obtained, the better." It belongs at the end of the task in the agent's first `user` message, separated from the task by a blank line. In a team, where a lead agent starts helper agents, the sentence also closes each helper's brief. Anthropic's runs on Claude Opus 5.5 used this placement.